One successful request isn't the finish line for a Claude Enterprise MCP tunnel spread over multiple clusters or hosts. Unless the procedure you are following specifies which install to test, keep making the test tool call and checking every cluster's or host's `mcp-proxy` log. Testing is complete when all of them have logged a fresh `request completed` line.